`sshHostCommands` is a key in a Claude Code settings file that the Claude Desktop app reads. Each entry adds an SSH connection to the Desktop environment selector, but the host is not written in the file. It comes from a command. When you create the connection, or create another machine for it, Desktop runs the entry's command on your computer and connects to whatever host that command prints. The key needs Claude Desktop v3.6556.0 or later on macOS or Linux, or v4.16336.0 or later on Windows, signed in with a Claude account.